The finance partner of a wedding-planning marketplace noticed that Claude Code use climbed in the autumn. She asks the engineering lead which Claude models account for it and roughly what each one costs.

The Claude Code Analytics API answers this kind of cost analysis question. It returns token usage and estimated costs broken down by Claude model, as daily aggregates for each actor (a user or API key). The lead fetches one day per request and sums by model over the period:

```bash cURL
curl "https://api.anthropic.com/v1/organizations/usage_report/claude_code?\
starting_at=2025-09-08" \
  -H "anthropic-version: 2026-10-21" \
  -H "x-api-key: $ANTHROPIC_ADMIN_KEY"
```

The cost figures are estimates, and his report labels them that way. The call needs Admin API credentials and is available on the Claude API; Claude Platform on AWS users view Claude Code usage on the Claude Console's **Usage** page instead.